**The Fast mode toggle for Claude Tag**

The **Fast mode** toggle allows fast mode (faster output at a higher cost per token) for Claude Tag, which is Claude in Slack. An Owner finds it under **Capabilities** at **Organization settings > Claude Code** (`claude.ai/admin-settings/claude-code`). Turning it on is one of two steps: fast mode draws from usage credits, so the Owner also turns those on at **Organization settings > Usage**. The toggle is locked for an organization billed through AWS Marketplace.